Claude Code was not being used only by developers at Syracuse University, Jeff Rubin told Anthropic. His example was one of the university's classroom development people, who doesn't know Python. One week after Claude Code was turned on, this staff member shut his conference room door and started a session to prototype control system software. Rubin, Syracuse's Senior Vice President and Chief Digital Officer, said it was the kind of thing that makes you think "Okay, this is real."